# Troubleshooting: finding the right beta method for files and deployment runs

These entries cover the Anthropic Python SDK, where `client` is the SDK client. Both `client.beta.files` and `client.beta.deployment_runs` are beta resources.

**"I fetched my file and got metadata, not its contents."** Metadata and content come from different methods. `client.beta.files.retrieve_metadata(file_id)` sends GET `/v1/files/{file_id}` and returns a `BetaFileMetadata`. The content comes from `client.beta.files.download(file_id)`, which sends GET `/v1/files/{file_id}/content` and returns a `BinaryAPIResponse`.

```python
metadata = client.beta.files.retrieve_metadata(file_id)  # BetaFileMetadata
content = client.beta.files.download(file_id)            # BinaryAPIResponse
```

**"Which method adds a new file?"** The method is named `upload`, unlike the `create` methods of resources such as vaults. `client.beta.files.upload(**params)` posts to `/v1/files` and answers with a `BetaFileMetadata`. To see the files afterwards, `client.beta.files.list(**params)` sends GET `/v1/files` and returns `SyncPageCursor[BetaFileMetadata]`.

**"My type annotation on the delete result is wrong."** `client.beta.files.delete(file_id)` returns a `BetaDeletedFile`, not a `BetaFileMetadata`. Its request is DELETE `/v1/files/{file_id}`.

**"I am looking for a deployment's runs under `client.beta.deployments`."** Reading runs is the job of a separate resource, `client.beta.deployment_runs`, which has two methods, both GET requests. `retrieve(deployment_run_id)` calls `/v1/deployment_runs/{deployment_run_id}` and returns a `BetaManagedAgentsDeploymentRun`. `list(**params)` calls `/v1/deployment_runs` and returns `SyncPageCursor[BetaManagedAgentsDeploymentRun]`. The related `client.beta.deployments.run(deployment_id)` method, a POST to `/v1/deployments/{deployment_id}/run`, returns the same `BetaManagedAgentsDeploymentRun` type.

```python
runs = client.beta.deployment_runs.list()
run = client.beta.deployment_runs.retrieve(deployment_run_id)
```